**Q: Minimum Claude Code version for PR Steward on self-hosted runners?**

Claude Code v2.1.317 or later, for now. PR Steward, Claude's automation that works on pull requests, can run in a self-hosted environment as long as that environment's runners meet this version.

The bar rises on February 16, 2027. From that date, runners need Claude Code v2.1.345 or later to run PR Steward, so update your runners for auto mode before then. To remain at or above PR Steward's minimum version after that, upgrade the runners as new Claude Code releases come out.